The finance director of a regional gym chain doesn't write SQL. Each time she needs a number before a meeting, she files a request with an analyst and waits, even though the figures sit in the company's Databricks tables.

Databricks Genie, used through Claude, removes the need to write the query. Genie is a natural language interface that translates plain English questions into SQL queries against an organization's data. It relies on metadata about tables and columns to understand business terminology. With the Databricks Genie Agent Server added as a connector in Claude, she can type:

"What was our revenue growth last quarter?"

Claude uses Genie to generate the appropriate query and execute it. The translation considers table structures, column names, and relationships, so the SQL matches the database. The Genie Agent Server covers one Genie Agent (formerly called a Genie Space).